**Q: Our Zoom integration has to schedule meetings for anyone on the team. I assumed `meeting:write` is the scope for that. Is it?**

Not for any user's meetings. The authentication-flows guide in the partner-built Zoom plugin, kept in Anthropic's knowledge-work-plugins repository, lists three common Zoom OAuth scopes (requested permissions) for meetings. `meeting:read` reads meeting data. `meeting:write` creates and updates meetings. The one described as creating and updating any user's meetings is `meeting:write:admin`. Since your integration schedules on behalf of everyone on the team, `meeting:write:admin` is the scope whose description matches that need.